**A ticket comes in and I don't know how urgent it is or who should own it. Which command in Anthropic's Customer Support plugin handles that?**

Use `/triage`. It categorizes, prioritizes and routes a support ticket or customer issue, returning a structured categorization, a priority assessment and routing recommendations.

The plugin's README shows an illustrative example:

```
/triage Customer says their dashboard has been showing a blank
page since this morning — they're on the Enterprise plan
```

In that example Claude labels the category as Bug, sets the priority to "P2 — High (core feature broken, enterprise customer)", names the product area as Dashboard / Frontend, recommends routing to Tier 2 Support, and suggests an initial response to the customer.